Mateo builds a web app for a language exchange club. Its message panel is created only when a member clicks a button, and he wants it filled with the conversation so far at the moment it opens.

The Zoom Video SDK for Web provides this through the chat client, the object returned by `client.getChatClient()`. Its `getHistory()` method returns the chat history for the current session. The chat guide in the Zoom plugin for Claude loops over the result:

```javascript
const history = chatClient.getHistory();

history.forEach(msg => {
  console.log(`${msg.sender.name}: ${msg.message}`);
});
```

Every message in the history exposes `sender.name` for the author and `message` for the text, so Mateo can draw one row per entry when the panel appears. The history is described as covering the current session.